Running `axt-verify events FILE` on an export that mixes events from several child organizations produces failures: every event whose `organization_uuid` differs from the UUID passed with `--org` fails. The fix is to split the export by organization and verify each part with its own `--org`. `axt-verify` is Anthropic's verifier for the Access Transparency transparency log (beta), and this behavior matches how the logs are arranged. There is no combined log for a family of organizations. Every child has its own log and its own origin, the fixed string that identifies that log.